A supermarket's training catalog groups staff sign-ups under course headings, and one heading renders as an empty line. The developer has also written code to merge repeat sign-ups by the same person in the same Claude course.

A Claude Academy enrollment from the Admin API names its course in two fields:

```json
{
  "type": "academy_enrollment",
  "course_id": "acco_tk9do23ky8ac",
  "course_title": "Claude Code 101"
}
```

`course_title` is the English title, and it is `null` when the course isn't offered to your organization, which explains the blank heading. Grouping by `course_id` avoids the problem, with the ID or a placeholder displayed when the title is missing. A catalog in another language needs its own translations, as the title arrives in English. The merging code can go: a member has at most one enrollment in each course.